A graphic designer asks Claude to mock up an event page with a particular display typeface from Google Fonts. In the studio, the headings show up in a plain font instead, though the same mock-up looks right on her personal connection.

The mock-up is an artifact, and when an artifact in Claude Desktop or claude.ai loads a typeface from Google Fonts, it sends requests to two hosts:

```text
fonts.googleapis.com
fonts.gstatic.com
```

Neither host is required. If the studio network blocks them, the artifact still renders, using fallback typefaces, which matches what she sees. To get the intended lettering, she can ask the administrator to allow both hosts. If the administrator keeps them blocked, the block should reject requests quickly and not drop them silently, so the page's first render isn't delayed.